Claude Opus 4.6 lists two cutoff dates. The training data cutoff is August 2025, and the reliable knowledge cutoff is May 2025, three months earlier. The reliable knowledge cutoff marks the date through which a model's knowledge is at its most extensive and reliable, so May 2025 is the date that indicates how far the dependable knowledge of Claude Opus 4.6 reaches.